**The `zoom-general` skill in the Zoom plugin for Claude**

Anthropic's knowledge-work-plugins GitHub repository includes a partner-built Zoom plugin, which helps plan, build and debug Zoom integrations. One of its skills, `zoom-general`, lives at `partner-built/zoom-plugin/skills/general/SKILL.md` and serves as a cross-product reference. It is a second stop: the plugin's workflow skills are preferred first, and `zoom-general` is meant for use once the workflow is clear. At that point it supplies shared platform guidance, app-model comparisons, authentication context, scopes, marketplace considerations and routing between APIs and MCP.

The skill's frontmatter sets `user-invocable: false`. It also lists trigger phrases, among them "zoom integration", "getting started", "which zoom sdk", "zoom platform", "choose zoom api", "zoom scopes", "marketplace", "cross-product" and "api vs mcp".

For a complex developer query, `zoom-general` works as a classifier and chaining layer, sorting the request and stringing together the skills that answer it. It first detects product signals in the query. It then picks a single primary skill and attaches secondary skills for auth, events or deployment edges. A clarifying question is the exception: the skill asks one short clarifier, and only when two routes match with similar confidence.

Two examples in the skill show the result. The request "Create a meeting, configure webhooks, and handle OAuth token refresh" routes to the chain `zoom-rest-api -> zoom-oauth -> zoom-webhooks`, with REST as the primary skill. The request "Build a custom video UI for a Zoom meeting on web" routes to one skill, `zoom-meeting-sdk-web-component-view`. The complete TypeScript implementation and the handoff contract are kept in `references/routing-implementation.md`.